# Code review: moving an MCP tunnel deployment to a second workspace

**Context.** A team uses MCP tunnels on Claude Platform (research preview) with programmatic access, where the tunnel stack authenticates to the Tunnels API through a federation rule. Its first tunnel lives in the organization's default workspace. A pull request adds a second tunnel, deployed with Docker Compose, with these notes:

```text
workspace selected at creation: analytics (not the default)
tunnel ID:          copied from first deployment
tunnel domain:      copied from first deployment
federation rule ID: TODO, not on the tunnel page
organization ID:    unchanged
workspace ID:       not set
```

**Comment 1: the workspace.** Tunnels are workspace-scoped. Since `analytics` was selected in the sidebar's workspace picker at creation, the new tunnel belongs to `analytics`. Authorization in the Tunnels API follows the workspace memberships of the rule's service account, so add that account to `analytics`, and set the ID when deploying:

```text
ANTHROPIC_WORKSPACE_ID=<ID of the analytics workspace>
```

A Helm deployment would carry the same value in `api.wif.workspaceId`.

**Comment 2: the copied identifiers.** Take the tunnel ID (`tnl_...`) and the domain (of the form `abcd1234.tunnel.anthropic.com`) from the new tunnel's detail page in the Claude Console. The domain feeds the proxy's `tunnel_domain` and the server certificate's subject alternative name (SAN), so the first tunnel's value would be wrong in both places.

**Comment 3: the TODO.** The detail page won't show a rule ID, because the rule is org-level and isn't stored on the tunnel. Read the `fdrl_...` value from the **Rules** tab of the Workload identity page.

**Comment 4: organization ID.** Leaving it unchanged is correct. Programmatic access needs this UUID, and the Organization page in the Console confirms it.